When a Leveraged Buyout (LBO) model is being built in a live Excel workbook, Excel handles calculation itself and a separate recalculation step is unnecessary. In that setting, the Office Add-in / Office JS environment, Claude is directed to leave Python/openpyxl aside and call Office JS through `Excel.run(async (context) => {...})`. A calculated cell receives its formula like this:

```js
range.formulas = [["=B5*B6"]]
```

Setting `range.values` is off limits for any cell that should calculate. The guidance comes from lbo-model, a skill in the model-builder plugin of Anthropic's anthropics/financial-services repository.